On the train home, Samir opened his phone, connected to the Claude Code session still running on his office workstation, and asked for a report on how his skills were being used. He got one line back and wondered whether his mobile signal was at fault:

```text
Skill usage reports are not available on this connection.
```

The signal isn't the cause. Samir ran `/skill-doctor` over Remote Control, the way of reaching a Claude Code session from a phone or browser. Claude Code doesn't send the skill usage report over Remote Control and replies with that message instead.

To get the report, he has to work on the machine where the session is running. He can type `/skill-doctor` in the terminal there, or run this command on that same machine:

```bash
claude -p "/skill-doctor"
```